**Q: In Form Creator, what's the difference between list-forms and display-form? They sound like the same thing.**

They cover two separate steps. In Form Creator, the Claude marketplace plugin for Jotform, `list-forms` finds or lists your forms by name, topic or date, or answers which forms you have. It suits a question like "what forms do I have?" and is not for showing a single form. `display-form` shows one specific existing form so you can see or try it, and it applies when you ask to see, show, open, preview or view that form. The listing states that `display-form` is not for finding or listing forms, which is the job of `list-forms`, and not for sharing a form's link.